Sam, a data platform manager, has his review folder and tools ready in Claude Cowork but stalls at the chat bar. His instinct is to type "write reviews for my team," and he suspects that says too little about what he actually wants.

This prompt works for the task, with or without the Human Resources plugin:

```
I'm writing quarterly reviews for my reports. For each engineer in my team list, draft the review in our framework with evidence linked for every claim, drawing on their work this quarter and their last review's growth areas. Flag where I need to add my own judgment; do not write the rating.
```

Sam copies it into Cowork with the working folder selected, the one containing his framework, template, last cycle's reviews and roster. The prompt names the framework, demands evidence, brings in prior context and reserves the rating for him.